**I exported `RUST_LOG=anthropic=debug` and ran my Claude program, yet nothing shows up. What did I miss?**

Most likely the subscriber. The Anthropic Rust SDK (in beta) writes its logs through the `tracing` crate, and seeing each request and response takes two steps: your program adds a subscriber, which is the component that collects and outputs `tracing` logs, and you run it with the environment variable set. You've done the second step. For the first, a subscriber such as this one works:

```rust
tracing_subscriber::fmt::init();
```

With that line in place, start the program with `RUST_LOG=anthropic=debug` again, and the SDK's requests to the Claude API and the responses it receives will appear in the output.